Two senior developers have argued for a week over whether to keep their application as one large program or split it into many small services. A colleague, tired of the stalemate, shares an opinion from Pooja Brown, CTO of Tribe AI, a startup building AI products for large enterprises. In Anthropic's case study she said that debates of monolith versus microservices, the names for those two designs, are gone and "have become Claude's problem." That is Brown's view, offered while explaining that Tribe sells outcomes. She also said what stays with people: "human judgment, human experience, and understanding the real problem you're trying to solve." The colleague suggests they spend the next meeting on the problem their users have.